Imagine conversation-handling code that strips the leading thinking block from the final assistant turn before calling the Claude API. The request is still served, but with thinking off. Writing the first words of the reply as a prefill leads to the same outcome on models that accept prefill, because thinking happens at the start of an assistant turn only when that turn isn't prefilled. Both results come from the turn structure rules of extended thinking, the deprecated `"enabled"` type with `budget_tokens`.